**Q:** How do I stop Claude Desktop from moving scheduled tasks to the cloud when we migrate to Claude Enterprise? And can I do it after rollout?

**A:** Do it before users first sign in to Claude Enterprise. In **Organization settings > Capabilities**, turn off the **Scheduled tasks** toggle, and tasks stay on users' computers. The toggle has a broad effect: members then can't use tasks that run in the cloud on a schedule or from a webhook, whether from Claude or Claude Code. Turning it off after rollout doesn't bring tasks back. Tasks that already moved stop running, and their copies on the computers stay paused.